The Claude model selection matrix pairs each of four needs with a model to consider starting with:

| Need | Starting model |
| --- | --- |
| Highest available capability | Claude Fable 5.2 |
| Complex agentic coding and enterprise work | Claude Opus 5.6 |
| Speed and capability for well-scoped coding, agent, and enterprise workloads | Claude Sonnet 5.6 |
| Lowest latency and price | Claude Haiku 5.5 |

Each row names a model to begin testing with on Claude Platform.